A concert promoter has two agents that look things up online: one checks venue details and the other drafts artist bios. After an upgrade from 0.14.0, the venue agent can't start sessions. The bio agent starts normally and reports no error, yet it no longer has online lookup.

Both symptoms share a cause. In self-hosted Claude Managed Agents releases after 0.14.0, web tools are off by default. An agent that names `web_search` or `web_fetch` and leaves that tool on can't start sessions, which is the venue agent's case. Other agents lose the tools with no error, which is the bio agent's case.

The fix for both is to turn on web tools. Any deployment coming from 0.14.0 or earlier whose agents use either tool needs that step as part of its upgrade.